A change gets refused, an expected control isn't there, or a request comes back with an error code. Any of these can happen to a team whose platform provides Anthropic's Enterprise Frontier Safeguards (EFS) to other companies, and all three are subjects of EFS platform troubleshooting. As an example of the third kind, an engineer setting up status change events on Claude Platform may see a 403 or a 404 while registering the webhook endpoint, and should then apply the webhook registration fixes.